**How does Pulpit AI decide which parts of a sermon become video clips?**

It hands the sermon transcript to Claude. In Pulpit AI's video clip selection feature, as described in Anthropic's customer case study, Claude analyzes the transcript to identify impactful moments, and video clips are created with appropriate titles and categories. The selection therefore works from the written record of what the preacher said. Video clip selection is one of several Claude-based features Pulpit AI offers pastors and congregation members, alongside multi-format content and feedback on sermons.